A startup's technical co-founder is planning a launch schedule and worries that much of it will go to catching and repairing bad output from an AI model. He asks how another company fared when it built a product on generated code.

Vibecode, which lets people build mobile apps from their phone by talking with Claude, offers one account. According to Anthropic's case study, implementation moved quickly for two reasons. First, Claude's reliable code generation meant that Vibecode didn't need extensive error-handling infrastructure. Second, the API integration was straightforward, with predictable outputs that allowed rapid movement from testing to production.

The wording matters for his plan. The case study says Vibecode did not need extensive error handling, which is different from needing none, and it describes Vibecode's own experience.